**Our Go job sends Claude a daily report PDF that's only useful for 24 hours. How do I say so at upload time and confirm it took effect?**

Add `ExpiresInSeconds` to the Files API upload; 86,400 seconds is one day. With the Claude API Go SDK (1.65.0 or later, no beta header), where `report` is the opened PDF:

```go
temporary, err := client.Files.Upload(ctx, anthropic.FileUploadParams{
    File:             anthropic.File(report, "report.pdf", "application/pdf"),
    ExpiresInSeconds: anthropic.Int(86400),
})
if err != nil {
    log.Fatal(err)
}
fmt.Println(temporary.ID, temporary.ExpiresAt)
```

The returned metadata exposes `ID`, the file's identifier, and `ExpiresAt`, its expiry time. Values from 3,600 to 7,776,000 seconds are allowed, and the setting can't be changed later. Messages that reference the file after it expires fail, and expiry doesn't guarantee deletion.